Two situations cause an exported workspace ID to have no effect on a Workload Identity Federation exchange on Claude Platform. In the first, a loaded profile, meaning a named configuration file, already sets `workspace_id`. Explicit profile fields prevail, and environment variables fill only the gaps. In the second, the `ant` CLI runs without any profile and leaves the exported value out of the exchange. The remedy for `ant` is a federation profile containing `workspace_id`, with `ANTHROPIC_PROFILE` set to that profile's name. The variable passed over in both situations is `ANTHROPIC_WORKSPACE_ID`.